The draft is text-heavy, and a research editor asks the analyst which extra visuals could be added beyond the required set. Task 4 (Chart Generation) of the initiating-coverage skill, part of the equity-research plugin in Anthropic's anthropics/financial-services repository, lists ten optional charts for greater visual density and storytelling.

Nine are numbered in a run: chart_19 Customer Acquisition Trends, chart_20 Unit Economics Evolution, chart_21 Product Roadmap Timeline, chart_22 Geographic Expansion Map, chart_23 R&D Investment Trends, chart_24 Sales & Marketing Efficiency, chart_25 Working Capital Trends, chart_26 Debt Maturity Schedule and chart_27 Ownership Structure. The tenth is chart_35 Analyst Price Target Distribution.

The analyst can add none, some or all of them to the 25 required charts. Choosing chart_20, chart_23 and chart_26, for example, brings the report to 28 charts, and all ten bring it to 35.